**CloudTrail Management events on Claude Platform on AWS**

Management events are CloudTrail's class for control-plane operations, and two groups of Claude Platform on AWS actions belong to it. Vault and webhook actions are included because they hold secrets, namely vault credentials and webhook signing secrets, and benefit from default-on audit logging. Workspace, external key, telemetry destination, compliance, and rate limit increase request actions are included as organization-scoped control-plane operations.